A product manager asks whether last week's change to a real-estate listing writer actually did anything. The Go developer had marked the agency's long writing guide for reuse across requests to Claude, and the listings read exactly as before.

The answer is in the usage data, not in the text. With prompt caching, where a block carries a `CacheControl` marker, the Claude Go SDK exposes two token counts on each response for verifying hits: `resp.Usage.CacheCreationInputTokens` and `resp.Usage.CacheReadInputTokens`.

```go
fmt.Println("cache creation:", resp.Usage.CacheCreationInputTokens)
fmt.Println("cache read:", resp.Usage.CacheReadInputTokens)
```

The first counts input tokens used in creating a cache entry, and the second counts input tokens read from the cache. Generating two listings back to back, inside the default 5-minute lifetime, and printing both numbers each time gives the manager real figures.